Protein-stability screens at a food-science lab take around twelve hours, and the lab deploys the same agent on two platforms. The developer wants results to arrive reliably on both.

The screens run as MCP Tasks, long MCP calls available in Claude Managed Agents sessions with async tools (beta, header `managed-agents-2026-04-01`). If the session requires reauthentication before a task ends, it goes idle with an error and the script never gets the result. Prevention depends on the platform:

- **Claude Platform on AWS:** reauthentication is required 6 hours after the last user event. Send a `user.message` before then, and run the task on the primary thread, because that message doesn't reauthenticate a subagent's thread.
- **First-party Claude Managed Agents:** it can be required once a session is several days old. Start long tasks in a new session.